Nadia wants her support agent to wake only for top-priority incidents on one service. She has been guessing at filter names and hard-coding how the notices should arrive.

With MCP Events, the Beta extension to the Model Context Protocol, the server tells her both things. On a server that advertises `io.modelcontextprotocol/events`, her client calls `events/list`, which returns the event types on offer. Each type has an `inputSchema` describing its subscription arguments, the values that narrow a stream to something like "P1 incidents for service X".

The client validates Nadia's arguments against that `inputSchema` before subscribing. It then picks a delivery mode from the event type's `delivery` list. The possible modes are poll, push and webhook, and an event type may list any non-empty subset of them, so her client chooses only among those that this particular type names.